**Does the order of `log_keys` mean anything? I'd guess it's simply newest first.**

Order is meaningful, though it isn't a single newest-first list. `log_keys` is the array of verifier keys returned by `GET /v1/compliance/transparency_log/keys`, part of the beta Access Transparency transparency log in the Compliance API. It is grouped by algorithm: ECDSA keys lead, and keys of other algorithms come after them.

Inside each algorithm's group, the top position goes to the key that signs new checkpoints. The other keys of that algorithm follow from newest to oldest. The array always contains at least one key.

To verify a particular signature line, select the key by `key_hash`, the first 4 decoded bytes of the line's base64 value. Position alone won't identify the signer of an older saved checkpoint.